Microsoft Graph consent is the permission that Claude for Outlook needs for features that look beyond the email or event currently open. Those features include search, triage, reading a whole thread, free/busy lookups, and move or flag actions, and they are not supported without the consent. In an organization, an administrator can grant Microsoft Graph consent once for everyone.